The Operations dashboard and the Quality Register are the two live dashboards of the Claude for Manufacturing plugin, and both are internal pages. Priced downtime appears on the Operations dashboard. Customer names and customer-notification deadlines appear on the Quality Register. Each page stays private until the user chooses to share it, and none of the plugin's skills does the sharing.